Checking a data center's health means that an operations agent has Claude call a status tool for 30 servers in a single turn. The engineer worries that so many calls and replies will put the previously stored conversation out of reach, and begins splitting the checks into small batches. On the Claude API, that workaround is unnecessary for prompt caching.

The lookback that searches backward from a `cache_control` breakpoint for an earlier cache entry checks at most 20 positions. On the Claude API, a run of consecutive `tool_use` blocks counts as one position, and a run of consecutive `tool_result` blocks also counts as one. The 30 consecutive calls and their 30 consecutive results take two positions instead of 60. A turn with many parallel tool calls doesn't push the previous request's entry out of the window on its own, although the turn's other blocks still use up positions.